A company that plans to extend Enterprise Frontier Safeguards (EFS) to its customers through Amazon Bedrock needs different instructions from a company that only wants EFS for its own use. The second company follows the Bedrock setup page for the beta, which sends it to AWS for access and configuration. The first company sets that page aside and follows the guide called "Offer Enterprise Frontier Safeguards on Amazon Bedrock."